Detector D3 in the fraud-detection skill of anthropics/healthcare needs the lists of providers that state Medicaid programs have sanctioned or terminated. About 30 of those state lists are available already merged into one normalized feed, published by OpenSanctions at `https://data.opensanctions.org/datasets/latest/us_<st>_med_exclusions/targets.simple.csv`. The skill walks through the entries in `states[]` and combines the results in the `state_medicaid_exclusions` table. The setting that triggers this behavior is `kind: "opensanctions-medicaid"`.